`client.messages.create()` on an `AnthropicAWS` client sends a Messages API request to Claude Platform on AWS from Python. The client is in beta. This call greets Claude Opus 5.6 and caps the reply at 1,024 tokens:

```python
from anthropic import AnthropicAWS

client = AnthropicAWS()

message = client.messages.create(
    model="claude-opus-5-6",
    max_tokens=1024,
    messages=[{"role": "user", "content": "Hello!"}],
)
print(message)
```

If your organization has a Zero Data Retention (ZDR) arrangement, confirm that it covers Claude Opus 5.6 before running the code.